**Follow-up request rejected after a tool call**

Suppose an MCP (Model Context Protocol) client gets a tool request from Claude, runs the tool, and then sees its next API call rejected. One cause is how the earlier assistant turn was rebuilt: editing the thinking content or leaving off its signature makes the follow-up invalid. The rule is to send thinking blocks back unchanged, signature included. In the Ruby client tutorial, `assistant_content` follows it with the Anthropic Ruby SDK:

```ruby
when Anthropic::Models::ThinkingBlock
  { type: "thinking", thinking: block.thinking, signature: block.signature }
when Anthropic::Models::RedactedThinkingBlock
  { type: "redacted_thinking", data: block.data }
```